Who fixes an environment problem for Claude Code's PR Steward depends on its comment on the GitHub pull request. A setup script repair belongs to someone who can edit the environment, with a restart afterward, and the comment begins `Claude PR Steward couldn't start on this pull request because the setup script`. Choosing a first or a replacement environment belongs to an Owner, after which you comment `@claude steward`. Those cases read `your Claude organization hasn't picked where it runs yet` and `it can't use the environment that your Claude organization picked for it`.